**Q: What does the "path forward" chapter of the 2026 State of AI Agents Report cover?**

Chapter 04 of the 2026 State of AI Agents Report, a guide published on claude.com, is titled "The path forward" and is about driving AI agent adoption in 2026. It has four themes: how optimistic leaders are about the business impact of agents, which barriers get in the way of adoption, how agents are shifting the way employees spend their time, and what plans organizations have for more complex agents. Each theme comes with survey results broken out for three segments, which are Startups & SMBs (small and mid-sized businesses), Mid-Market companies and Enterprises, alongside a total across respondents.